`Parsed()` is called on the content blocks of a response from `client.Messages.Create<T>()` in the Claude C# SDK. It gives access to the object that the SDK parsed from Claude's structured output, meaning JSON that follows the schema derived from `T`. A LINQ chain maps the blocks through `Parsed()`, keeps the values of your type, and takes the first one if it exists.

```csharp
// response came from client.Messages.Create<ContactInfo>(...)
if (response.Content.Select(block => block.Parsed()).OfType<ContactInfo>().FirstOrDefault() is { } contact)
{
    Console.WriteLine(contact);
}
```